**Q: We've started using skills in Claude, and I'd like to see what happens to them over time. Which events does the Compliance API log for skills?**

The Compliance API activity feed (`GET /v1/compliance/activities`) has these six skill activity types:

- `claude_skill_created`
- `claude_skill_deleted`
- `claude_skill_enabled`
- `claude_skill_disabled`
- `claude_skill_replaced`
- `claude_skill_security_scan_completed`

Each one can identify the skill through `skill_id` and `skill_name`. Both fields are optional and nullable, so handle records where they are absent or `null`. One exception affects what you will see: for a skill that works as a plugin, the feed records a `claude_plugin_*` activity instead of the `claude_skill_*` one. A query that passes only the six skill types in `activity_types[]` therefore misses events for those skills.